**Recognizing a forked session at startup**

A session that began as a fork was labelled `"resume"` in hook data before release 0.3.214 of the Claude Agent SDK for TypeScript, so that value alone did not reveal a fork. Release 0.3.214 gave forks a label of their own. The new value is `"fork"`, and it is reported as source by SessionStart hooks.